**Q: Which release of the Python SDK first let custom tools have permission policies in Claude Managed Agents? I'm deciding how low my dependency floor can go.**

Version 2.19.0 of the `anthropic` package was the first with permission policies on custom tools, so set your floor there if you rely on them. With this feature in the beta Managed Agents API, your client handles each `agent.custom_tool_use` event by its `evaluated_permission`. On `"allow"` you run the tool and send a `user.custom_tool_result`. On `"ask"` you first send a `user.tool_confirmation`. On deny you do nothing, because the server answers the call itself.

The reference custom tool loop, the `async` pattern for clients that real users depend on, needs 2.19.0 or later and also Python 3.11 or later.